**We're moving our webhook receiver to a new hostname. Can the old URL just 301 to the new one for Anthropic's organization events?**

Don't do that. A redirect (`3xx`) is one of three things that make Anthropic automatically disable an organization webhook endpoint (beta, Claude API). The other two are a URL that resolves to a non-public IP address and deliveries that keep failing.

While an endpoint is disabled, Anthropic skips its events and never sends them later, and you get no notice. Change the endpoint's `url` with `POST /v1/organizations/webhooks/{webhook_endpoint_id}` instead, and make sure the new hostname resolves to a public address. If the endpoint has already been disabled, send `"state": "enabled"` in an update, then check your resources for anything you missed.